**`permissions.allow` and Claude in Chrome tools**

A `permissions.allow` rule for a Claude in Chrome tool doesn't end the review in a Code session of Claude Desktop on 3P. The Auto mode safety classifier still reviews calls such as a navigation, typing, or running a script, and where the classifier can't run, Claude Code asks the user. Claude Desktop 20.24353.0 or later runs Claude in Chrome calls without a review when the session is in bypass permissions mode. Earlier versions do so only after Claude Code's built-in safety check ends.